**Q: My Claude Sonnet 5 agent is fully automated and fires turns back to back with no human waiting. I picked the 1-hour cache "to be safe". Mistake?**

A modest one. In Anthropic's August 23, 2026 triage job on Claude Sonnet 5, with cache reads priced at $0.20 USD per million tokens, a session without pauses cost $0.60 on the 5-minute prompt cache and $0.70 on the 1-hour cache. For an uninterrupted loop, the 5-minute setting was cheaper.

Reconsider if delays creep in. With 5% of turns paused, the two settings were about equal ($0.69 on 5-minute, $0.70 on 1-hour). At 10% paused, the 5-minute session rose to $0.99 while the 1-hour session cost $0.71.